Every Monday, a grant writer's assistant agent starts from nothing. The developer who supports her nonprofit has been pasting last week's whole transcript into the new conversation so the agent knows which funders were researched and which drafts are finished. The pasted text grows each week.

Memory solves this more directly. As a context engineering strategy, memory is structured note-taking: the agent writes to persistent external storage. It can then track progress across tasks and sessions without keeping everything in active context.

Anthropic's API offers this as the memory tool. The developer implements a file-backed memory handler, the model drives it itself, and the developer can guide what the agent writes to `/memories`, such as funder findings and draft status. The next session then picks up where the previous one left off, and the weekly transcript paste is no longer needed.